**Columns of the plugin Inventory table**

The Inventory table in Claude Organization settings (Team and Enterprise) has one row per plugin or skill. Name gives the item's name, plus its creator when a member made it. Source names the marketplace or repository, or reads Member for a member-created item. Capabilities lists the connectors and tools the item uses. Audience shows who can use it, such as everyone or specific groups. Users (30d) counts the people in the organization who used it in the last 30 days. Rows also carry a Security scan or Version column.